**The pane jumps back to its first tab**

Arjun, a computer science student, is building a two-tab pane as a Claude Code mod, a plugin that draws its own interface. Whenever he edits his code, the pane forgets which tab he was on. He wonders whether he broke something.

He tracks the tab in a module-level variable:

```javascript
let tab = 'one'
```

A variable like this lives only until the module reloads, and editing the module during development is one case that reloads it. The new instance starts again from the initial value. That makes module variables right for things that are harmless to lose, and the active tab of a pane is a typical example.

If losing a value would hurt, Arjun has two longer-lived places. `$.state` survives a reload within the session, and `$.store` holds what a user expects to find next time.